# Troubleshooting: `the work item carried no sessions token`

**Applies to:** Claude Managed Agents, self-hosted environments, SDK `EnvironmentWorker` (Python, TypeScript, Go), sessions with memory stores attached.

**Symptom.** The work item fails and the worker logs `the work item carried no sessions token`. In the Go SDK the error is `ErrSessionMemoryNoToken`. Look for it in the worker's log, because memory mount and sync problems are logged there and never sent to the session.

**What it means.** A work item is one unit of queued work that a worker claims. For a session with memory stores, the worker needs the per-session `secret`, and while memory support is enabled it fails the item when that value is absent. The message says that the `secret` did not arrive. There are two causes:

1. Memory on self-hosted environments isn't enabled for your organization.
2. The script that spawns your sandbox didn't pass the secret along.

**Fix.** Forward `ANTHROPIC_WORK_SECRET` into the sandbox. The method that services a single already-claimed item (`handle_item()` in Python, `handleItem()` in TypeScript, `HandleItem()` in Go) falls back to that environment variable for the per-session secret.

**If forwarding isn't the issue.** An in-process worker polls and runs work in one process. Should such a worker still log the message, contact support.

**Getting the session moving.** A work item failed on a mount error such as this one leaves its session `idle` with `requires_action` and no error event. Correct the host first, then send `user.interrupt`, which re-queues the work so that the following claim retries the mount.